**Q: Help, Terraform won't let me tear down the Bedrock memory store I made with the Anthropic provider. I never turned on any protection. What's going on?**

The protection is on unless you turn it off. The `deletion_protection` argument of `anthropic_beta_bedrock_memory_store` defaults to `true`, and while it is `true` Terraform refuses to destroy or replace the memory store, either of which deletes it.

Removing the store takes two steps. First set the argument to `false` and apply that change:

```terraform
resource "anthropic_beta_bedrock_memory_store" "example_beta_bedrock_memory_store" {
  name                = "User Preferences"
  deletion_protection = false
}
```

Once that apply has finished, you can destroy or replace the store.